**How do I get the same syllabus map from Claude next term?**

*I like the format Claude produced for this course: weeks in tiers, locked and flexible tags, clickable topics. I teach a different class next semester. Do I need to rebuild it from scratch and hope it comes out the same?*

There is a more direct route. Ask Claude to turn the format into a skill, which lets you reuse the dependency-map format for another course, such as next semester's. The new course still needs its own syllabus attached as context, and a topic list with week numbers is enough. Review the locked and flexible tags on the new map too, since they are Claude's reading of textbook orderings and prerequisite logic.